**Q: I read that citations and JSON schemas clash on the Claude API. I'd love a little app that looks up news and returns structured results. Is web search ruled out too?**

No. On Claude Opus 5.6 and Claude Sonnet 5.6, web search works in a request that uses structured outputs, the feature that holds the reply to your schema through `output_config.format`. The limit is that the resulting JSON carries no citations, so build the app without expecting them.

The clash you read about concerns the citations feature, which returns a 400 error when paired with structured outputs. Since web search is a server tool, call `messages.create()` in Python or TypeScript and read the JSON from the last `text` block.